A product manager at a fitness startup has an idea for live group classes over video. Before assigning engineers, Tomás needs to know which of Zoom's many developer options fits the idea and what each choice would cost him in tradeoffs.

That decision is the job of plan-zoom-product, a skill in the Zoom plugin for Claude found in the anthropics/knowledge-work-plugins repository. The skill chooses the right Zoom building surface, meaning the Zoom product or interface that an integration is built on, and explains the tradeoffs clearly. It decides among nine candidates:

- REST API
- Webhooks
- WebSockets
- Meeting SDK
- Video SDK
- Zoom Apps SDK
- Phone
- Contact Center
- MCP

Its description says to use it when choosing between these for a specific product idea or integration goal. Tomás's group-class idea is that kind of specific input.